**Q: While streaming from Go, can I see roughly how many tokens the thinking is using? I'm also after cache diagnostics and system message events.**

The Anthropic Go SDK (anthropic-sdk-go) has support for all three. Version 1.45.0 (2026-05-21) added the thinking-token-count beta, which provides estimated tokens in thinking block deltas when streaming. Those counts are estimates, and the feature shipped as a beta. Cache diagnostics arrived as a beta in version 1.43.0 (2026-05-13) and became generally available in 1.76.0 (2026-09-28). Client support for `system.message` streaming events came in version 1.52.0 (2026-06-24), making 1.52.0 the first version that includes all three.